Bringing a new hire into Claude Enterprise (claude.ai) by script begins with an Enterprise Admin API key that has `write:members`, which authorizes `POST /v1/organizations/invites`. If plans change before the person accepts, the same scope lets you take the invitation back with `DELETE /v1/organizations/invites/{invite_id}`. Checking where an invitation stands calls for `read:members` and a request to `GET /v1/organizations/invites/{invite_id}`, or to `GET /v1/organizations/invites` for the list.